# Decision guide: when and how to retry a failed Claude Messages API request

The HTTP status of a failed `POST /v1/messages` call is not enough to decide on a retry. Read `error.details.error_code` in the response body and choose by the code.

**Wait for the `retry-after` header, then send again**

- `ramp_limit_exceeded` (HTTP 429): the request would go over a ramp limit, a cap on how fast usage can grow.
- `schema_compilation_rate_limit_exceeded` (HTTP 429): the JSON schemas in the request cannot be compiled at the moment, usually because the organization has reached its schema compilation limit.

**Retry, honoring a delay only if one is given**

- `authorization_check_unavailable` (HTTP 503): one of the organization's approvals from Anthropic could not be read right now, and nothing was done. Wait for the `Retry-After` delay when the response includes it.

**Retry directly**

- `compaction_unavailable` (HTTP 529): a transient server reason kept the compaction from completing.

**Retry first, then investigate**

- `cmek_key_unreachable` (HTTP 503): the API could not reach the workspace's customer-managed encryption key. If retries keep failing, confirm in your key management service that the key is available, or contact Anthropic support.
- `storage_not_ready` (HTTP 503): the workspace's storage is not ready. Try again in a minute. Should it remain unready after 10 minutes, look at its status under Storage destinations in the Claude Console, and then contact your Anthropic account team.

**Do not retry**

- `authorization_check_inconclusive` (HTTP 503): a required authorization check could not be completed for the request, and sending it again will not help. Contact Anthropic support.

On a streaming call, these statuses apply when the API rejects the request before the stream starts. A later error arrives through the stream with no status of its own.